To give a saved session a new title in the Claude Agent SDK for TypeScript, a developer calls `renameSession`, which arrived in version 0.2.74. Attaching a tag to a session file is the job of `tagSession`, which followed in 0.2.75, the release in which `SDKSessionInfo` gained its `tag` and `createdAt` fields. Version 0.3.352 added `code: 'SESSION_NOT_FOUND'` to the errors that both functions throw when the session was not found.

```ts
renameSession(sessionId, title, opts?)  // 0.2.74
tagSession(sessionId, tag, opts?)       // 0.2.75
```